An allow rule for `Bash(npm test)` keeps working while `Bash(python*)` stops applying, because the second grants arbitrary code execution and the first is narrow. Other rules set aside include `Bash(*)`, `PowerShell(*)`, `Bash(timeout *)`, `Bash(* --version)`, some wildcarded paths such as `PowerShell(C:\tools\x.exe *)`, package-manager run commands, and allow rules for the `Agent` and `Monitor` tools. The removal is temporary, and the rules come back on exit. Claude Code does this when a session enters auto mode, the permission mode where a classifier model reviews actions.